# How to move code to a newer version with the code-modernization plugin

Anthropic's code-modernization plugin for Claude Code calls a move to a newer version of the same technology an *uplift*. Because the existing code stays, the steps that extract and review business rules (`extract-rules` and `review`) can be skipped. Four commands make a complete path:

```
/code-modernization:modernize-preflight <name> --source <path to your code>
/code-modernization:modernize-assess <name>
/code-modernization:modernize-uplift <name> [source-version] [target-version]
/code-modernization:modernize-verify <name>
```

1. For a large system, add `map` and `brief` before the build. They supply the order of units and an approved phased plan.
2. Let `modernize-uplift` work from the delta catalog, the list of breaking changes that this code really hits. It repairs those and nothing else.
3. Expect one pilot unit first, with its lessons recorded, and batches afterward.
4. Watch for a redirect. When the catalog shows that most of the code would be rewritten, the command tells you and points to `transform`.
5. Read the proof: one test suite, run on the old version and the new.

## What a pilot looked like

The plugin's README reports a Java 8 to 17 pilot on the `jetty-util` module of Eclipse Jetty. The same 946 tests produced matching results on both Java versions. Of 56 critical rules, 25 had no test, so 50 tests were added; the resulting 996 ran on each version without differences.

Six changes surfaced only by building and running both versions, since reading the code had not predicted them. Among them were a direct buffer reported as memory-mapped on 17, a bundle plugin that writes an invalid manifest and still says SUCCESS, and a build on JDK 13 to 16 that would have shipped Java 8-labelled classes that crash on Java 8.